Yardi Virtuoso, according to its listing in the Claude marketplace, lets users do three things: ask complex operational questions, explore strategic scenarios and perform analysis. The listing says that no manual data extraction is needed for this work, and that all of it is grounded in "accurate, enterprise-grade Yardi data", which is the listing's own characterization of that data.